# Design Note: Why Our Claude Project Sets Up Evaluation Before Tuning Prompts

## Context

Our team is building an application on Claude, and reliability depends on two different kinds of work. One is prompt engineering, which gives us techniques for crafting better prompts. The other is prompt evaluation, which tells us how well the prompts perform. This note records which comes first.

## Definitions

*Prompt engineering* is the body of best practices for writing and refining a prompt, so that Claude understands precisely what we are asking for and how we want it to respond.

*Prompt evaluation* is automated testing that reports objective metrics on a prompt's effectiveness. It puts measurement in the place of guesswork.

## Decision

The team learns and establishes evaluation first, then applies prompt engineering techniques.

## Reasoning

Each engineering technique is a change made in the hope of improving a prompt. Without a measurement, we could only guess whether the change helped. Understanding evaluation first gives us the foundation for measuring improvements as techniques are applied. Once we can measure prompt effectiveness reliably, we can experiment with different approaches and know definitively which ones work better.

## Alternative considered

We could begin by polishing prompts and add measurement later. Under that order, early choices between wordings would rest on impressions, with no objective metric behind them.

## Consequences

- A proposed prompt change is accompanied by its evaluation results.
- Disagreements over two wordings are settled by the metrics.
- Neither discipline replaces the other: engineering produces candidate prompts, and evaluation judges them.